**How the Claude Tag BigQuery connector reaches BigQuery**

The Claude Tag BigQuery connector works by calling BigQuery's HTTP API. It is its own connection, separate from the personal connectors that members have in claude.ai. An admin adds it for Claude Tag, and Claude uses it with a service-account credential of its own instead of a member's credential.